**Permissions in the Softr connector**

The Softr connector, which connects Claude to the AI app builder Softr, runs every action with the user's own permissions. The user also picks an access level when connecting, and that choice is made per workspace. Three levels are available: read-only, edit, or full access.